# Claude Code Review charges: questions from a finance team

**Does Code Review draw on the usage included in our plan?**
No. Claude Code Review is charged by token usage and paid from usage credits, apart from the plan's included usage.

**Who pays when a developer requests a review?**
The organization does. Neither the author of the pull request nor the person asking for the review is billed.

**We use Amazon Bedrock for other Claude Code features. Which bill shows Code Review?**
The Anthropic bill. The answer is the same for organizations that use Google Cloud's Agent Platform or Microsoft Foundry for other Claude Code features.

**What does Avg $/run mean in the analytics dashboard?**
At claude.ai/analytics/code-review, the **Repository breakdown** table gives each repository an **Avg $/run** value, an estimate of the mean cost, before credits, of the reviews Claude posted. It shifts with pull request size and with the review level. Analytics figures can differ from the invoice, so use the Anthropic bill for invoice-accurate spend.

**How do we turn that average into a forecast?**
Multiply it by the pull requests the repository opens per month. If the repository reviews **After every push**, multiply once more by the typical pushes per pull request.

**How are per-repository limits denominated?**
An Owner sets them in US dollars at list price, before discounts, separately for Code Review and for PR Steward, which can push fixes to pull requests. Their spend resets on the first of the month (UTC), and organization-level limits still apply.